Players of a tabletop role-playing companion wait in silence while Claude writes a whole dungeon description into a `save_scene` tool. The developer wants the text to appear as it is written, and wants to record the fix's properties in the project wiki.

Fine-grained tool streaming fits. It sends a tool's input to the client while Claude is still generating it, skipping server-side buffering and JSON validation. The developer sets `eager_input_streaming` to `true` on the `save_scene` definition and enables streaming on the Messages API request. Fragments may add up to partial or invalid JSON, so the parse needs a guard.

For the wiki's data handling entry, two statuses apply. The feature is eligible for HIPAA readiness. It is also eligible for zero data retention, with the caveat that restrictions apply to Covered Models. Both statuses are listed for `/v1/messages`.